Business Associate Agreements (BAAs) come up twice in the rules for Enterprise Frontier Safeguards (EFS) on Amazon Bedrock, and the effect depends on the other party. A BAA with the cloud provider doesn't lift the restriction on protected health information (PHI): traffic that includes PHI must not use EFS. A BAA with Anthropic affects the whole organization, because EFS is not currently available on Bedrock to a company that has one. EFS on Bedrock is in beta.